**Confirming the latest version of Claude Desktop**

Before setting up a local MCP (Model Context Protocol) server in Claude Desktop, a user with an existing installation should confirm that the app is current. The command for this sits in the Claude menu and is labeled "Check for Updates...". Anyone who doesn't have the app yet can get the build for their system at claude.ai/download, where Claude Desktop is offered for Linux, Windows and macOS.